**Q: Auditing built-in tools before leaving Claude Sonnet 4 for Claude Sonnet 5.6. We use file editing and code execution. What has to change for each?**

For the text editor tool, Claude Sonnet 5.6 accepts exactly one version, `text_editor_20250728`. Give the tool the name `str_replace_based_edit_tool`, and delete any code you wrote for the `undo_edit` command.

For code execution, upgrade to `code_execution_20260521`.

In short, your audit has four items: the text editor's version string, its tool name, leftover `undo_edit` handling, and the code execution version. These steps are for code coming from Claude Sonnet 4, and they also cover earlier Sonnet models such as Claude Sonnet 3.7.